Replies to Hannah's multi-step outreach campaign for a cybersecurity consultancy have been thin. She can't tell whether the first email falls flat or people drift away at a later follow-up, and she does not want to rewrite every step on a guess.

The `campaign-performance-analyzer` skill, included in the Enginy plugin for Claude, finds where a campaign loses prospects, according to Enginy's marketplace listing. It works from Enginy campaign data, so it applies to campaigns whose results are in Enginy.

The listing describes three moves. The skill compares engagement and replies across the campaign's steps, identifies the weakest point, and helps choose what to test next. For Hannah, the comparison across steps answers her question about the first email versus the follow-ups. With the weakest step identified, she can aim her next test at that step.